The `send_to_user` tool definition for a Claude Fable 5 agent has a name, a description and an `input_schema`. The schema is an object with one property, a string called `message`, and that property is required. The description tells the model which kinds of content belong in the call:

```json
{
  "name": "send_to_user",
  "description": "Display a message directly to the user. Use this for progress updates, partial results, or content the user must see exactly as written before the task finishes.",
  "input_schema": {
    "type": "object",
    "properties": {
      "message": {
        "type": "string",
        "description": "The content to display to the user."
      }
    },
    "required": ["message"]
  }
}
```